**Session (self-hosted Agent Proxy setup)**

A session, in a self-hosted Agent Proxy setup, is the Claude Code process that does the work. It runs as the user of the runner, the pod, VM, or container that took it. The proxy adds your services' credentials to the session's requests. Anthropic has the session's queue and its transcript, the record of what Claude reads and writes.